Code Mode, a Claude Code feature whose code makes tool calls, became available in sessions that have OpenTelemetry tracing on with version 2.1.333. The release also changed what those traces record. Each tool call that Code Mode's code makes now gets its own spans, the units of work in an OpenTelemetry trace.